**We run a live chat feature and a nightly tagging job, both on the Claude API. What's the best case if we adopt batch processing?**

The best case is 50% of the spend on standard-tier traffic that no one is waiting on. Chat users are waiting for replies and batch adds latency, so that spend stays out. The nightly job counts if it currently runs at the standard tier and can wait. As an illustration, if it costs $400 a month, the ceiling is $200.

Traffic that already runs as batch adds nothing to the figure. Confirm the discount on Anthropic's Pricing page before computing, and check that your platform supports batch: first-party availability should not be assumed for Bedrock, Vertex or Foundry.